Remote sessions in the Compliance API originate from several Claude products, and each is labeled. Claude Tag in Slack yields `claude_tag`, the earlier Claude in Slack app `claude_in_slack_legacy`, Cowork on claude.ai web or mobile `cowork_remote`, and a project with `is_coordinated` true `claude_projects`. The set will grow as other surfaces launch, so an unknown label should be handled as unclassified rather than as a failure. A null label covers sessions predating the field, surfaces that leave it unstamped and unrecognized tag values. The label is `product_surface`, returned by `GET /v1/compliance/apps/sessions/remote`.